The canonical SEP PR is a pull request in the main Model Context Protocol (MCP) repository that SEP-3398 (accepted 2026-10-14) requires before a proposal is submitted to the queue for formal review, on both sponsorship paths. Authors use a placeholder number until that PR supplies the SEP number, following SEP-1850. A PR sponsored by a Working Group (WG) links to the WG review and approval, while a proposal sponsored by the Core Maintainer group may start directly in the main repository. The PR records the sponsoring group's decision and its consultation with affected WGs.